Without the `compact-2026-09-04` beta, a Claude API harness that goes on truncating history in its own code cannot keep the thinking in the turns it retains, because those blocks fail the preserved-thinking prefix check. It can remove that thinking itself, deterministically and on record, provided it never does so partway through a tool round. The impact should be measured and the choice written down. An alternative with an equivalent result is to send `drop_block`, a mode of `prefix_mismatch_behavior`, starting at the compaction and on every request after it.